**No error, no output, just waiting**

A developer on a seed-catalog website creates a blank agent on the team's self-hosted Claude Managed Agents server and asks it to count rows in a file. The agent issues a `bash` call, and nothing follows.

One possible cause is the environment that was selected for the session. A blank agent's built-in tools, such as `bash`, run on a worker, and a worker picks up its work by polling an environment. With no worker polling, the first tool call waits until one runs it. To check, the developer asks an administrator, the person who creates environments, to open that environment in the server's console and look at its **Workers** tab. If none is there, the session needs an environment that a worker is polling.